When an idea such as Bayesian reasoning keeps slipping away halfway through an explanation, write down two things: the concept that has you stuck and the parts you do grasp, for instance calculating odds or conditional probability in the abstract. That description is how you open a learning session with Claude Opus 5.5, which asks diagnostic questions, finds the specific misconception, and constructs the explanation from there. Attaching data matters only if you want a workbook based on your own numbers.